# Design note: tenant isolation for Claude Agent SDK deployments

**Context.** A service runs Claude Agent SDK sessions for several tenants. The default `query()` options cannot be relied on for isolation, because some inputs are read regardless of the `settingSources` option (`setting_sources` in Python). Through them a process can absorb host-level configuration and per-directory memory.

**Decision.** The design combines three measures:

1. Each tenant runs in its own filesystem.
2. Every call sets `settingSources: []`, which drops user, project, and local settings.
3. Every call sets `CLAUDE_CODE_DISABLE_AUTO_MEMORY=1` in `env`.

**Inputs that follow the host.** Endpoint-managed policy, meaning an MDM plist, a registry policy, or a managed settings file, loads from the host under any source list. If such a policy should not apply, the plist, registry policy, or file is removed from the host.

Sandbox credential restrictions behave similarly. When the command sandbox runs, Claude Code reads `~/.claude/settings.json` for `sandbox.credentials` `deny` entries and `credentials.files` `mask` entries, and it keeps them as restrictions although user settings are excluded. These entries can only reduce what sandboxed commands reach. Removing them from `~/.claude/settings.json` is the way to disable them.

**Inputs that follow the credential.** Server-managed settings are fetched when the process authenticates with an organization credential, so per-tenant filesystems leave them in place. The fetch happens on an eligible configuration with a qualifying credential, such as an organization OAuth login, a directly configured API key, or a `user_oauth` Anthropic profile. The design treats them as present, since the SDK cannot switch them off and only an Owner in the Claude organization controls them.